To save time, Ingrid's deployment tool fires twelve requests in parallel, each configuring the same Plugin for a different group in her Claude Enterprise organization. A few come back with `503`, and those groups are left unchanged.

This is expected behavior of the Set Plugin Installation Setting endpoint of the Claude Plugins API (`POST /v1/organizations/plugins/{plugin_id}/installation_settings/{target}`). When several writes for one Plugin arrive at the same time, the server handles them one after another and can answer some with `503` instead of applying them. Such a `503` carries `x-should-retry: true`, and the write is safe to repeat.

Ingrid should change the tool to send a Plugin's installation-setting writes one at a time. If a `503` still appears, the tool waits a second or two and sends that write again. The Plugins API requires Claude Enterprise without HIPAA readiness enabled.